**Q: Admin here. How do I stop Claude Code refusing prompts because our machine policy's `apiKeyHelper` is overridden by server-managed settings?**

Any one of three changes clears it:

- Keep the helper and its API address in effect.
- Name Anthropic's API address in the server-managed settings.
- Remove the helper from the machine's policy.

The refusal exists in Claude Code v2.1.314 or later. It arises when server-managed settings from the claude.ai console are the selected source, which leaves a helper in a managed settings file or MDM policy inactive. It affects sessions that would use a saved claude.ai login when the policy turns on a cloud provider or any source sets a non-Anthropic API address, and the server-managed settings neither set a helper nor name Anthropic's address.